# Annotated request log: bootstrapping a plugin from its first tagged build

The requests below come from the one-time setup job of a CI release pipeline using the Plugins API. The API serves Claude Enterprise organizations only, not Claude Console organizations or those with HIPAA readiness enabled. The job's Enterprise Admin API key has `read:plugins` and `write:plugins`, and this workflow needs both.

```http
GET /v1/organizations/plugin_marketplaces?owner_type=organization&source=manual
```

The filters reflect two requirements. A pipeline-published plugin must belong to the organization, and its marketplace must be `manual`, since Git-synchronized marketplaces accept no uploads. The job keeps the ID of the marketplace it wants.

```http
POST /v1/organizations/plugins
```

This creates the plugin from the first build, with the saved ID passed as `marketplace_id`. Leaving `marketplace_id` out would place the plugin in the library marketplace instead. The first build becomes the served version, the one members get, and the response's `latest_version_id` is its ID. After a `5xx` or a lost response, the job stops for investigation instead of resending blindly.

```http
GET /v1/organizations/plugins/{plugin_id}/versions/{version}
```

The job checks the first build's `content_scan` here. It proceeds on `null`, or on `completed` with `pass` or `warn`.

```http
POST /v1/organizations/plugins/{plugin_id}

{"served_version_id": "<latest_version_id from the create response>"}
```

This call looks redundant because the build is already served. Its purpose is the pin: once it succeeds, later uploads are stored without reaching members, which leaves time to check each one. No unpin operation exists, so the team has committed to promoting every future build it wants served.

One task remains outside the log. Serving a version does not make the plugin available. A plugin created through the API inherits its marketplace's default installation setting, which is `not_available` unless someone has set one.